# Decision guide: the Slack bot gave no reply

Use these questions when the `claude-quickstarts` Slack × Claude Managed Agents bridge does not answer an @mention.

**Did the bridge start?** `FATAL: no agent or environment ID` means `claude-lock.json` is missing beside `package.json` or lacks one of the two IDs. Either `ant apply agents environments` has not run in this directory, was run from another one, or stopped partway. Run it again from the bridge directory and read its error.

**Is the bridge log empty?** Slack is not reaching you. Read ngrok's request log:

```bash
curl localhost:4040/api/requests/http
```

No `/slack/events` POSTs means Event Subscriptions was not saved or Socket Mode is on. Start `bun run dev` first, then turn Event Subscriptions on with Request URL `<url>/slack/events` (`<url>` being the tunnel address), add `app_mention` (for DMs, `message.im` and App Home → Messages Tab) and save.

**Does the log show `[agent] kickoff` and nothing after?** Look for `/managed-agents/webhook` POSTs in ngrok. If there are none, the Anthropic workspace is mismatched or the endpoint was not saved. A 401 points to an `ANTHROPIC_WEBHOOK_SIGNING_KEY` mismatch.

**Does the log show `chat.postMessage failed`?**

- `invalid_auth`: `SLACK_BOT_TOKEN` is wrong; check whether it starts with `xapp-`.
- `missing_scope`: `chat:write` is absent.
- `not_in_channel`: run `/invite @your-bot` in the channel.

**Did a warning appear instead of an answer?** The bridge posts the reply only when the idle event's `stop_reason` is `end_turn`. With `requires_action` it warns that the agent is waiting on an approval nobody can give, and it withholds the half-finished preamble. `budget_reached`, `refusal` and `retries_exhausted` produce warnings too.